The `design-handoff` skill in Anthropic's design plugin (GitHub repository anthropics/knowledge-work-plugins) makes accessibility one of the five areas of a developer handoff. Four items fall under it: focus order, ARIA labels and roles, keyboard interactions, and screen reader announcements. The other four areas are visual specifications, interaction specifications, content specifications and edge cases.